**Q: If Claude Desktop moves my local Cowork project to my Claude account, that means my files get uploaded, right?**

No. The project's folders and files stay on your computer, and nothing is uploaded or deleted. Earlier sessions on that computer stay there too, still listed under the project in Claude Desktop.

These items go to your Claude account:

- The name, description, and instructions, including any Google Drive links. For a project linked to a project in Claude, the description and instructions go into that linked project instead.
- A copy of the project's memory, provided memory is on for your account.

The move is automatic on Pro, Max, and Ultra plans. On Team and Enterprise plans, it happens once Chat and Cowork unified is on for you.